The paused state of a scheduled deployment in self-hosted Claude Managed Agents is one reason that it stops starting sessions. The server pauses a scheduled deployment when a resource that it relies on, for example an environment or a vault, has been archived or is missing. A blocked MCP server host triggers the pause as well. To resume, check the runs for the error, then have the person who created the scheduled deployment correct it and unpause it.